Helga edits everything her content team publishes. She keeps a pinned note of house terminology in the Slack channel and asks writers to paste it into each request to Claude. Half of them forget, and the drafts come back inconsistent.

Claude Tag has channel memory for this: entries saved for a channel that apply to everyone's threads there, not only the sender's. Starting a message with `@Claude remember for this channel:` saves what follows.

```text
@Claude remember for this channel: headlines use sentence case, "sign up" is the verb and "signup" is the noun, and the product is never called a platform.
```

After Helga sends it once, the rule covers every later draft in that channel, whichever writer asks. Entries should stay short, since long ones crowd out everything else. A full style guide is better linked in the channel or stored in a connected tool Claude can read.